**Restart, recreate or upgrade: matching the rollout to the change**

Different edits to a self-hosted Claude Managed Agents server take effect through different commands.

**A settings-file edit on Docker Compose.** Take the console as an example. `console.serve` (`CMA_CONSOLE__SERVE`) decides whether the server serves its console, and it's `true` unless changed. To turn it off, put this in `compose.config.yaml`:

```yaml
console:
  serve: false
```

Run `docker compose restart cma-server` from that file's directory, then check that `docker compose ps cma-server` shows `healthy`. The restart succeeds even when the server can't start.

**A memory change on Docker Compose.** More memory raises the event read limit, the cap on bytes of one thread's events that the server reads into memory. This edit goes in `docker-compose.yml`, where `cma-server` gets a memory limit of at least 6 GiB. It calls for recreating the container:

```bash
docker compose up -d --force-recreate cma-server
```

Wait first for idle sessions and stopped sandboxes, or sessions are interrupted and unsaved memories can be lost. Use a terminal free of `ANTHROPIC_`, `CMA_`, `SSL_CERT_` and proxy variables, repeat the `COMPOSE_FILE` value or `-f` options that started the stack, and confirm `healthy` afterward.

**A memory change on Kubernetes.** Raise the server Helm chart's `server.resources.limits.memory` above its 6 GiB default, together with `server.goMemLimit` where that is set. Apply it with `helm upgrade` from the installed release's archive, not a newer one, passing every values file and `--set` value in use. Then restart the servers and check the rollout status.